**Showing the math behind a price target**

Fatima's memo, drafted with Claude, states a target price. She knows the committee's skeptic will ask how it was reached and what happens if growth disappoints.

A follow-up prompt makes Claude expand the valuation. Claude shows the underlying math and how the valuation changes under different scenarios. For a DCF (discounted cash flow) valuation, Fatima can write:

```
Show me the DCF math step-by-step: revenue assumptions, margin
projections, discount rate, terminal value. Then create a sensitivity
table showing how the target price changes if growth rates or margins
differ from base case by 5 percentage points.
```

The sensitivity table lays out target prices for assumptions that depart from the base case. This continues Claude's investment memo workflow, which uses Claude Enterprise capabilities and data connectors that may require provider subscriptions or licenses.